**We have a long evaluation job on GitHub Actions that calls Claude using WIF. How do we keep it authenticated once the Anthropic token runs out?**

Keep the identity token file fresh. With Workload Identity Federation (WIF), the Anthropic SDK renews the access token for you, and on every renewal it opens the file named by `ANTHROPIC_IDENTITY_TOKEN_FILE` again. GitHub's token in that file is good for only about 5 minutes. When a job outlasts the Anthropic token's lifetime, repeat the fetch below at intervals, or run it inside a background loop:

```bash
curl -sS -H "Authorization: Bearer $ACTIONS_ID_TOKEN_REQUEST_TOKEN" \
  "$ACTIONS_ID_TOKEN_REQUEST_URL&audience=https://api.anthropic.com" \
  | jq -r .value > "$ANTHROPIC_IDENTITY_TOKEN_FILE"
```

Repeating it works because GitHub's request URL is valid throughout the job.